An infrastructure bot written in Go builds container images on request. Engineers complain that it goes silent for five minutes per build and ignores follow-up questions. With async tools on the Claude Messages API, the bot can answer the build call right away as still running, and Claude can call other tools or talk to the user in the meantime.

The Go SDK client with 10 retries, which helps the loop survive a short API overload, is:

```go
client := anthropic.NewClient(option.WithMaxRetries(10))
```

The wait tool, which Claude calls when only a pending result is left, is this entry in `tools`:

```go
{OfWaitTool20261101: &anthropic.WaitTool20261101Param{MaxWaitSeconds: anthropic.Int(600)}}
```

The first reply to the build call is an `anthropic.ToolResultBlockParam` carrying `Status: anthropic.ToolResultBlockParamStatusRunning`. When the image is ready, the bot sends another `tool_result` block for the same call. The bot answers the wait call itself, so the waiting happens in the Go code.